**Why the Zoom Video SDK guide favors YUV420**

YUV420, the raw video format of the Zoom Video SDK, is justified on three grounds in the Linux guide of the partner-built Zoom plugin in Anthropic's knowledge-work-plugins repository. First, it is efficient, needing 12 bits per pixel where RGB needs 24. Second, it is a standard, used by video codecs including H.264, VP8 and VP9. Third, it suits human vision, which is less sensitive to color than to brightness.